**Q: My Claude Code plugin generates slide decks and reports. How do I grade the actual output file instead of what Claude says about it?**

Point the grader at the file. In `claude plugin eval` (Claude Code v2.1.269 or later), set a `regex` grader's `target` or an `llm` grader's `focus` to `{ source: file, path: <path> }`. The grader then sees the contents of that one workspace file after the run.

File type matters for an `llm` judge. It views PNG, JPEG, GIF, and WebP files as images, but it refuses other binary files such as `.pptx` or PDF. For a deck or a PDF, render it to an image or write it out as text, then grade that version.

```markdown
---
type: llm
focus: { source: file, path: slide-1.png }
---
The slide has a readable title.
```